**The header is still sent, but the ceiling is back**

An online course company drafts full lesson workbooks with batch requests. Its job template sends a beta header and sets `max_tokens` above the standard output limit:

```text
output-300k-2026-03-24
```

After the template was switched to Claude Sonnet 5.6, those requests returned errors. The developer confirmed that the header was spelled correctly and still attached.

The spelling isn't the issue. On Claude Sonnet 5.5 this beta header raises the output limit for batch requests, but extended batch output isn't available on Claude Sonnet 5.6, where the header has no effect. A request whose `max_tokens` exceeds the standard limit returns an error. The parameter is `maxTokens` in Java and PHP and `MaxTokens` in C# and Go.

The template must keep batch output within the standard limit, so `max_tokens` has to come down. Longer workbooks could be divided across several requests.